**Skills seem to be turned off for my Claude account. Does that mean I can't reuse the NDA review process I just worked out?**

There is a fallback. A skill is a saved workflow that lets Claude run the same steps on a similar task, and the usual route is to save your review as one, for example under the name `nda-first-review`. When skills are off for you, keep the first message you sent to request the review and reuse it instead. For the next NDA, start a chat in your NDA playbook project, attach the counterparty's draft, and send that same message again.